**Virtual background in the Zoom Meeting SDK for Web**

Virtual background in the Zoom Meeting SDK for Web appears in two tables of the zoom-meeting-sdk-web skill, which ships in the partner-built Zoom plugin for Claude. The skill's browser support matrix marks the feature as supported on Chrome, Firefox and Edge, and as unsupported on Safari, iOS and Android. Its troubleshooting table is narrower: for the issue "Virtual background not working", it says the feature requires SharedArrayBuffer plus Chrome or Edge.